The old server under a fishing-charter assistant is being retired. The agent has built up notes on tides and productive spots, and the developer has blocked out a weekend to migrate them, assuming they sit somewhere on that disk because the tools run there.

The notes are in a Claude Managed Agents (beta) memory store, and Anthropic hosts memory stores, including their version history, even when sandboxes are self-hosted. What appears on the server is a working copy. When a session attaches a store, the worker (the developer-run process serving the session) keeps that copy under `/mnt/memory/` in the sandbox and syncs changes back. It deletes the copy when it finishes with the session.

The store itself needs no migration. Before disposing of the old disk, he should check `/mnt/memory/` for copies left by workers that exited without running their teardown.